The Claude Code champion kit, written for team members who promote Claude Code by sharing their own results, recommends keeping posts short. The right level of detail is generally a screenshot with a single line of context, or a brief before-and-after description. Each post should be compact enough that someone scrolling past still absorbs the point. The kit's reasoning is that a long write-up tends to be saved for later and forgotten, whereas a short post with a screenshot tends to be copied and tried.